Reducing hallucinations in Claude's outputs rests on three practices for developers building on Claude Platform. The first is allowing uncertainty, so that an answer does not have to sound sure. The second is grounding responses in direct quotes. The third is verifying claims with citations. A hallucination is fabricated or unsupported content in a model's output, and these practices minimize it; they are not described as eliminating it.